An engineering manager notices that her team's coding agents write code without knowing why a feature exists, and that every release ends with someone scrambling to write notes and brief the sales team. She is looking for a way to tie the build stage to the planning data. The Dragonboat plugin for Claude has a delivery area aimed at this. Its listing names four things: let coding agents build with context, track progress, close the loop on documentation, and automate release notes, enablement and launch plans. The plugin works with live data and insight from Dragonboat and the tools synced into it. To use it, her organization needs a Dragonboat account with MCP enabled, accessed at `<your-account>.dragonboat.io/mcp`.